**Q: Building a thin HTTP client by hand. Which Anthropic-specific headers does the service account update call take, and are they mandatory?**

Two such headers are defined for the Claude API's Update Service Account endpoint (`POST /v1/organizations/service_accounts/{service_account_id}`), and both are optional. `anthropic-version` is a string, and `anthropic-beta` is an array of AnthropicBeta values. In curl, the version header looks like this:

```bash
-H 'anthropic-version: 2026-10-21'
```

Authentication is a separate matter and is required: send an OAuth access token with the `org:admin` scope in the `Authorization: Bearer` header. An Admin API key is not accepted on this endpoint.